A subagent in Claude Code usually has fewer tools than the main conversation, even though it inherits that conversation's built-in and MCP tools. One filter strips a short list of tools wherever the subagent runs, and a second trims the built-in tools further when it runs in the background, as subagents do by default. One kind of subagent passes through neither filter and ends up with exactly the tool pool of its parent conversation: the fork.